**Which catalog was that plugin in?**

A sales operations specialist knows her company offers a plugin for quote templates. Her IT team has set up three separate catalogs, and she has been opening each in turn to look for it.

Her company runs a third-party (3P) deployment of Claude Desktop, where those catalogs are plugin marketplaces. Version 1.21459.0 (2026-07-14) added an All tab to organization plugins for 3P deployments. The tab browses and searches every configured marketplace at once. The release also labeled plugins with their source marketplace, so they can be filtered when more than one marketplace is configured. She opens organization plugins, selects All, and searches once for the quote plugin. If two similar results appear, the marketplace label shows where each comes from, and she can filter to the one she wants.